A platform engineer likes to read the settings of any add-on before running it. He wants to know which address the chat integration for his command-line assistant contacts and how its sign-in is set up.

The Slack plugin for Claude Code keeps its MCP server settings in the file `.mcp.json`:

```json
{
  "mcpServers": {
    "slack": {
      "type": "http",
      "url": "https://mcp.slack.com/mcp",
      "oauth": {
        "clientId": "1601185624273.8899143856786",
        "callbackPort": 3118
      }
    }
  }
}
```

Under `mcpServers` there is one server, named `slack`. Its `type` is `http`, and its `url` points to Slack's hosted MCP server at `https://mcp.slack.com/mcp`. The `oauth` block holds the `clientId` value `1601185624273.8899143856786` and a `callbackPort` of `3118`. He does not have to enter these values himself, because the server is configured automatically when the plugin loads and he is then prompted to authenticate via OAuth.